# Custom instructions for @Claude

@Claude is the agent that replies when tagged in a connected chat surface, and it is backed by remote Claude Code sessions. Its configuration includes custom instructions, which the `config-guide` skill of the claude-tag-troubleshoot plugin (part of Anthropic's claude-tag-plugins GitHub repository) defines as free text appended to Claude's system prompt for sessions under a given agent, agent scope or profile.

Four places accept them. An admin can write instructions on the org-level agent, on a workspace agent scope, on a channel agent scope, or on an identity profile, where the text takes the form of an instructions addendum.

When a session runs, the texts from these places are concatenated. The org-level agent's instructions lead, the workspace agent scope's follow, the channel agent scope's come third, and the addendum of each bound identity profile closes the sequence:

```
org-level agent  →  workspace agent scope  →  channel agent scope  →  each bound profile's addendum
```

The skill's advice on writing instructions fits this mechanism. Each instruction should be kept at the level where it belongs: universal conventions go at the org level, and context that is specific to one channel goes at the channel level. The skill also warns against duplication. A channel automatically inherits the org's text, so copying an org-level convention into a channel's instructions puts the same words into the system prompt a second time. Repeating the text, the skill says, "just bloats the prompt."